# Briefing: What outreach-composer Expects of Each Message

**Subject.** The outreach-composer skill, part of Anthropic's Small Business plugin, has a sequence patterns reference covering the structure and cadence of cold outreach, warm or referral outreach, post-meeting follow-up and re-engagement of a quiet customer. This briefing covers its guidance on the content of individual messages.

**New content every time.** All four scenarios share the rule that each message must add something new. A message whose only content is "checking in" trains its recipient to ignore the sender.

**Usefulness without a request.** The clearest application is message 3 of the four-message cold sequence. It offers the prospect something they can use even if they never buy, and the skill's examples are a relevant code change, a seasonal warning and a benchmark. The skill says most owners skip this message although it works most often, and it is read precisely because nothing else in the sequence comes without an ask.

**The first line of a referral.** When a prospect comes through a referrer, the person who made the connection, that name belongs in the opening line. Holding it until paragraph two throws away the sequence's only real advantage. Permission comes first: the referrer must be happy to be named, as an unapproved mention can cost the owner a relationship worth more than the deal.

**Subject lines.** Each one should reflect the angle of its own message. Four messages under an identical subject pile into a single thread, which reads as nagging.

**Length.** Every message has a ceiling, or maximum word count. The skill's phrase is "Ceilings are ceilings, not targets," and it holds that 40 words that say the thing outperform 118 words that circle it.